**Q: If I'm reading Canopy's build plan correctly, the agent isn't allowed to start on the UI until the contract and backend exist. True?**

Yes. The Canopy build plan, in Anthropic's archived anthropics/riv2025-long-horizon-coding-agent-demo repository, opens its implementation order with: "CRITICAL: Follow these phases IN ORDER. Do NOT skip to frontend UI before Phase 1 and 2 are done."

The order runs to 49 numbered steps across these phases:

- Phase 0: Monorepo Setup
- Phase 1: Shared Contract
- Phase 2a: Infrastructure
- Phase 2b: Backend
- Phase 3: Frontend
- Phase 4: Integration + Polish

One exception to strict sequencing is written in: Phase 2a can overlap with Phase 2b, so infrastructure and backend work may proceed together. Frontend work begins at step 24.